`[email:MESSAGE_ID]` is the format that the email-agent demo's `CLAUDE.MD` (in Anthropic's GitHub repository anthropics/claude-agent-sdk-demos) tells the agent to use when it refers to an email. References written this way are clickable in the demo's UI. The message ID goes in with its angle brackets intact, as in the file's made-up example:

```
[email:<abc123@example.com>]
```